No AI, Consultant and Tool Builder form one group among the five AI roles taught in the Claude Academy course "AI Fluency for Creative Work". Co-Creator and Medium form the other group. The course separates the two groups by asking whether AI-generated material appears in the final work the audience encounters, so the split places three roles on one side of that line and two roles on the opposite side.